A hotel concierge gem written in Ruby describes its types in RBS, Ruby's signature format. One method takes a chat message and reads the speaker and the text from it. Following an SDK upgrade, the declared type offers neither.

With Ruby SDK v2 (Claude API version `2026-10-21`), a value typed `Anthropic::MessageParam` in RBS has no `role` and no `content`, as that name is now a union with one class for each role. Switch the signature to the lowercase alias:

| Messages | RBS alias to use |
| --- | --- |
| Standard | `Anthropic::Models::message_param` |
| Beta | `Anthropic::Models::Beta::beta_message_param` |

Check any signature that already used `message_param`, because its meaning shifted. It previously described the hash form of a message. In v2 it is the union of the three role classes, `UserMessageParam`, `AssistantMessageParam`, and `SystemMessageParam`.